**Institutional-grade financial data inside Claude**

Someone who wants to work with institutional-grade financial data without leaving Claude will find a connector on the Claude marketplace whose listing claims to offer that access. Its tagline, "Clean Public Equity Fundamental Data", names the kind of information involved. The connector is Fiscal.ai, and the description of its data as institutional-grade comes from Fiscal.ai's own marketplace listing.